The `anthropic` crate's reference at https://docs.rs/anthropic lists further Cargo features of the Anthropic Rust SDK, which is in beta. The set of `admin`, `schemars`, `opentelemetry-0_33`, `test-util`, `native-tls` and the cloud platform features (`bedrock`, `aws`, `vertex`, `google-cloud`, `foundry`) is incomplete, since the crate defines other optional features as well. Any of them is enabled with `cargo add anthropic --features <feature>`.